Developers who want to build a QuickBooks integration with the Intuit Developer Platform can find a plugin for that job in the Claude marketplace. The listing says it handles setting up workspaces and apps, managing sandboxes and browser OAuth, and that it generates verified QuickBooks API calls through the platform. The plugin is named Intuit Developer.